**A sent system message is fixed history**

A mid-conversation system message, meaning a `role: "system"` entry with an operator instruction, stays in the conversation from the moment it is sent. On Claude models with preserved thinking, such as Claude Mythos 5.1 and Claude Haiku 5.5, removing it or changing its words invalidates the thinking produced after it. Applications should send one only when something has changed. For a reminder meant for a single turn, the Claude API offers a system message that clears itself.